Materially lower hallucination rates and tighter adherence to complex, multi-step instructions were what Claude showed against comparable models when a wealth management AI company ran its own tests. The company also judged that the models it picked consistently gave the best mix of accuracy, speed and reliability for financial services work. Those models were Opus 4.5 and Haiku 4.5, and the company was Nevis, which automates administrative tasks for financial advisors. The results come from Nevis's own testing, as reported in Anthropic's customer case study.